Check what credential you hold before writing the authentication line of a raw Claude API request. Holding an API key leads to the `x-api-key` header, which exists only for API keys. Holding an access token, issued after signing in to the `ant` CLI with `ant auth login`, leads to a bearer token, sent as `Authorization: Bearer` followed by the token.